The chat preview of an Excel file that Claude creates shows only the basic table structure. The actual spreadsheet holds working formulas, formatting, color-coded cells and typography, and these may not appear in chat. Before requesting changes to a campaign dashboard or a similar file, download it and open it to see the full sheet with all formatting intact.